Results from a batch of Messages requests can come back in a different order than they were submitted, so position in the output is not a safe way to match them. The `custom_id` that the developer assigned to each request does the matching. In the Claude API's beta Message Batches endpoint, the output is a `.jsonl` file, and its address appears, only after processing ends, in the batch object's `results_url` field.